**Design note: the security model of Claude's code execution and file creation**

*Threat.* The code execution and file creation feature in the Claude apps gives Claude a sandbox for running code, and that opens a risk of prompt injection: instructions that a bad actor hides in an external file or website. Such instructions could trick Claude into downloading and running untrusted code in the sandbox. They could also make it read sensitive data from a connected knowledge source, such as Remote MCP (Model Context Protocol) or a project, and leak it with an external network request.

*Scope of exposure.* Only data that Claude can access in the conversation can be leaked this way, meaning data that arrives through an individual user's prompt, project, artifacts or activated connections.

*Technical mitigations.* Anthropic limits how long a task can run and how long a single sandbox container can be used, to avoid loops of malicious activity. Sandbox environments are isolated and never shared between users. Network, container and storage resources are intentionally limited. A prompt injection classifier looks for malicious prompt manipulation and stops execution when it detects any.

*User controls.* A user can turn the feature on or off at any time and can stop Claude at any point. Claude gives user-friendly summaries of its actions, and what it did in the sandbox can be reviewed and audited.

*Remaining responsibility.* Anthropic recommends monitoring Claude while the feature is in use, stopping it if it uses or accesses data unexpectedly, and reporting issues with the thumbs down function in Claude. The feature has been red-teamed, and security testing continues as an ongoing process. Organizations are still encouraged to evaluate these protections against their own security requirements.